**Which clients can talk to a self-hosted Managed Agents server?**

*Half my team writes Python, one person only trusts shell scripts, and our product manager doesn't code at all. What can each of them use?*

All three are covered. A self-hosted Claude Managed Agents server accepts calls from the official SDK, from cURL, and from the `ant` command-line tool. Your Python developers can use the SDK, and the shell fan can choose between raw cURL requests and `ant` commands such as `ant beta:agents list`. Each of these needs the server's address as the base URL and a server API key instead of a Claude API key.

The product manager can skip code entirely. The server has its own console, where you create agents and run sessions in a browser.